A back end whose tokens are signed by Kubernetes, AWS, or Google Cloud can use that issuer to show `auth.claude.com`, Anthropic's authorization server, that its requests belong to a Linked billing (beta) app. The developer picks the issuer as **Identity provider** on the **Client authentication** tab, or clicks **Register a new issuer** to add it. The short-lived JWT the issuer then gives the back end is known as a client assertion.